**`session.error` as part of failure handling**

`session.error` events are one of three places where a Claude Managed Agents (beta) client reads a refusal or a failed turn in a session with async tools, the setting that lets the agent work while tool calls run. The other two are `stop_reason` (Java, PHP: `stopReason`; C#, Go: `StopReason`) and, on idle events, `stop_details` (Java, PHP: `stopDetails`; C#, Go: `StopDetails`). A client that reads only `stop_reason` should add the other two.